**Pairing a primary model with a fallback model on Claude Platform**

Fallback involves two roles. The primary model receives a request first and may decline it, which is called a refusal. The fallback model takes the refused request over. Each role raises its own questions, and Anthropic answers them in different references.

For the primary role, the question is which kinds of refusal to expect. Refusals carry a category, and the refusal categories reference shows, under every category value, the models that return it. A team whose primary model is Claude Opus 5.5 can read off which values are listed for Claude Opus 5.5.

For the fallback role there are two questions, both covered by the fallback models reference. The first is eligibility: which models are able to take over a refused request. The second is adaptation: what to alter in the request when one of them does, since a request written for one model may not be ready to send unchanged to another.

The `speed` field of fast mode is a concrete case of adaptation. With client-side fallback in the Anthropic Python SDK, a fallback entry that omits `speed` retries a fast mode request at `"fast"`, which returns a 400 error on a model with no fast mode. The fix is to set the entry's speed to `None` (null), not `"standard"`:

```python
from anthropic import Anthropic, BetaRefusalFallbackMiddleware

client = Anthropic(
    middleware=[
        BetaRefusalFallbackMiddleware([{"model": "claude-opus-4-8", "speed": None}]),
    ],
)
```

With this client, `None` removes `speed` from the retry, and a refused fast mode request is sent to Claude Opus 4.8 at standard speed. Reading `response.model` afterward shows which model served the answer.